**Q: What checks does my Claude Desktop bootstrap handler need on the bearer token? Node.js, Entra ID.**

Your bootstrap server, which returns per-user configuration, must verify the token's signature against your identity provider's JWKS (its published signing keys) and check `iss`, `aud` and `exp`. Anything that fails gets a `401`. With the `jose` library:

```js
import { createRemoteJWKSet, jwtVerify } from "jose";

const TENANT = process.env.ENTRA_TENANT;
const CLIENT_ID = process.env.CLIENT_ID;
const JWKS = createRemoteJWKSet(
  new URL(`https://login.microsoftonline.com/${TENANT}/discovery/v2.0/keys`),
);

// inside the handler
const token = (req.headers.authorization ?? "").replace(/^Bearer /, "");
let payload;
try {
  ({ payload } = await jwtVerify(token, JWKS, {
    issuer: `https://login.microsoftonline.com/${TENANT}/v2.0`,
    audience: CLIENT_ID,
    algorithms: ["RS256"],
  }));
} catch {
  return res.status(401).json({ error: "invalid_token" });
}
```

This establishes identity only. You still have to authorize the caller.